Adding an MCP (Model Context Protocol) server to Claude Code and looking after it later are done in two places. To check or manage servers you've previously added while a `claude` session is running, type the slash command `/mcp`. To register a server in the first place, go to your shell. Whichever shell you use, including Command Prompt or PowerShell, the registration works the same way, through `claude mcp add`.